**Searching the SDK for where skills get configured, I keep landing in `client.beta.agents`. Is that the namespace for generating a PDF from a single Claude call?**

That namespace belongs to Managed Agents, which is a different surface. For a single call on the Messages API, Agent Skills (instruction-and-file packages that Claude loads when relevant) need nothing from `client.beta.agents`, `sessions` or `environments`. You combine two request parameters instead: `container`, whose `skills` list names the skills to make available, and the code execution tool in `tools`, which runs them. The call itself is plain `client.messages.create(...)` with no beta header. In Python:

```python
client.messages.create(
    model="claude-opus-5-6", max_tokens=16000,
    container={"skills": [{"type": "anthropic", "skill_id": "pdf", "version": "latest"}]},
    tools=[{"type": "code_execution_20260521", "name": "code_execution"}],
    messages=[{"role": "user", "content": "Make a PDF handout on X"}],
)
```